"Costs are down and nothing else changed," a developer writes in a status update for a Claude-powered language-tutoring app. The week's edit was one sentence telling Claude to keep explanations under a set length.

Something else did change. An instruction of this kind is a brevity cap, and brevity caps save money by making replies shorter. The saving is therefore a reply-quality tradeoff rather than a free win, and the person who owns the product should see it. For a tutor, a shorter grammar explanation may or may not be acceptable to learners.

The update should report two numbers together: the cost saving and the change in median reply length. To get the second, the developer compares the median length of replies on the eval before and after the cap. The product owner can then decide whether shorter answers are worth the lower bill.